Nobody at a surveying company can find the new field-notes plugin in Claude, although the pipeline log shows a created plugin, a passing scan and a served version.

Two separate things are involved in the Plugins API. The served version determines which build members get, while the installation setting determines who can use the plugin at all. Serving a version does not make the plugin available. A plugin created through the API inherits its marketplace's default setting, and that default is `not_available` unless someone has set one.

Check `organization_installation_preference` and `organization_installation_preference_inherited` on the plugin. To change the setting, send `POST /v1/organizations/plugins/{plugin_id}/installation_settings/{target}` for the whole organization or one group, using an Enterprise Admin API key with `write:plugins`.

The API is for Claude Enterprise organizations; it is unavailable to Claude Console organizations and to those with HIPAA readiness enabled.